**I assumed the Tinysend plugin's newsletter skill only helps Claude draft text, and that I'd still have to send issues and manage my list somewhere else. Is that so?**

No, the skill reaches further than drafting. In the Tinysend plugin on the Claude marketplace, the `tinysend-newsletters` skill covers writing and editing drafts, and it also covers sending an issue. On the subscriber side, it includes adding, importing and removing subscribers. It can start a new newsletter as well, and it can read how existing tinysend newsletters and individual issues did. Its description says to use it when the person asks about their newsletters, so a request such as checking how a recent issue performed falls within its scope.